**What setup do the Fable 5 fallback examples need?**

*Beginner here. I want to try the Python examples from the Claude Cookbook guide on classifier fallback and billing for Claude Fable 5. Which SDK version do I install, and where does my API key go?*

That guide, published June 9, 2026, installs version 0.108.0 or later of the Anthropic Python SDK:

```bash
pip install -U "anthropic>=0.108.0"
```

The examples don't put the key in code. `Anthropic()` reads `ANTHROPIC_API_KEY` from the environment, so either export it in your shell or add it to a `.env` file, which the examples load first:

```python
from dotenv import load_dotenv
from anthropic import Anthropic

load_dotenv()
client = Anthropic()
```

Set the key before you run any of the live examples.